**The Bundle domain limit in the Claude Tag API**

The domain limit is a cap of 500 domain entries per Claude Tag Bundle, where a domain entry is an allow or block rule that matches requests. The count isn't restricted to entries created through the API, because entries that people added are part of the 500. After a Bundle reaches the cap, the next request to add an entry is refused with status `400` and the error code `domain_limit_exceeded`. The Claude Tag API is in beta and available to Claude Enterprise organizations only.